**Do Claude Mythos 5.2 and Claude Fable 5.2 have different data retention terms, or the same ones?**

The same terms applied to both. At their launch on November 9, 2026, Claude Fable 5.2 (`claude-fable-5-2`) and Claude Mythos 5.2 (`claude-mythos-5-2`) each required 30-day data retention. Neither was available under zero data retention unless Anthropic expressly authorized it.

For an organization that already operated under zero data retention, picking one model over the other didn't change the outcome: using either of them on those terms took express authorization from Anthropic. Without that authorization, the 30-day retention requirement was a condition of using the models.